The generic `id` on many delete responses, and `data.id` in webhook event data, were deprecated in the Anthropic Go SDK during December 2026. Version 2.22.0 started this on 2026-12-14, Claude Tag delete responses followed in 2.25.0 on 2026-12-18, and further delete responses in 2.26.0 on 2026-12-21. The replacements are fields named after the resource: `session_id` and similar names in webhook data, and `skill_id`, `message_batch_id`, `telemetry_destination_id` and the like in delete responses.